Claude Desktop 4.4212.0 is the minimum version for running an endpoint detection and response (EDR) sensor in the local Claude Cowork virtual machine, a beta feature for Team and Enterprise plans. On macOS, that version or a later one is required. On Windows, it must be the .msix build of Claude Desktop, 4.4212.0 or later, running on Windows 10 or 11 with hardware virtualization and the Virtual Machine Platform feature both turned on.